**Which Claude Managed Agents events tell me what the agent is doing behind the scenes, as opposed to what it says?**

Two agent events in Claude Managed Agents (beta) describe the process and hold no reply. The first, `agent.thinking`, signals that the agent is making forward progress through extended thinking. It is a progress signal only and does not carry the thinking content, so it suits an activity indicator and gives you no text to print.

The second, `agent.thread_context_compacted`, reports that the conversation history was compacted to fit the context window. A log or timeline can mark that moment. The agent's actual response comes through a different event, `agent.message`, as content blocks.